Neither HIPAA readiness nor entry to a selective beta should be assumed after a move to Claude Models on Google Cloud (Anthropic managed). Some beta features admit only selected organizations, and access is needed by the organization that will use the feature. HIPAA readiness, once turned on for an organization on this offering, stays on for good, and having it elsewhere doesn't transfer it. Both points trace to account setup, which produces a separate Anthropic organization for the Google Cloud project.